A customer in one of N26's European markets has a banking question late at night and would rather ask in their own language than in English. According to Anthropic's customer story about N26, the bank's customer-facing virtual assistant provides instant support in five languages and operates around the clock, so the hour is no obstacle. Claude also works behind the scenes at N26. It analyzes thousands of daily conversations, summarizes the interactions and identifies trends, and that analysis is meant to help improve service quality. The two pieces sit on different sides of the service: the virtual assistant answers customers directly, and the conversation analysis gives N26 summaries and trends drawn from what customers are saying each day.